A pharmacology researcher runs dozens of quick exploratory plots each day and watches her usage closely, but for the final dose-response analysis in a manuscript she wants the assistant's work checked. Claude Science (beta) in Claude lets her choose when that happens. Its Reviewer, the feature that checks Claude's work, runs on demand by default, which helps manage usage. She can leave it idle during exploration and run it when a result matters.

When she prefers not to request each check herself, such as during the week she prepares the manuscript figures, she can turn on auto-review. On Team and Enterprise, an admin may need to turn on some Claude Science features, and some aren't available to every organization.